Which cases a law school clinic accepts and which it declines are recorded as two lists: good-fit criteria for cases the clinic takes, and refer-out criteria for cases it does not take. Alongside them sit the questions students should ask a new client, which add to or replace the generic defaults, and the red flags that the intake summary should raise whenever they appear. All four lists belong under the `## Intake` heading of the practice-area guide that `/legal-clinic:build-guide` writes for the legal-clinic plugin in Anthropic's claude-for-legal repository.